**Our gateway rewrites fields on every call. Which of these matter for replayed thinking?**

*It stamps fresh `metadata`, picks a `service_tier`, toggles `stream` depending on the client, and repositions `cache_control` markers.*

None of the four affects it. On the Claude API, preserved thinking validates a thinking block you send back by checking that the prefix, meaning the conversation before the block, is unchanged. Today `metadata`, `stream` and `service_tier` all sit outside that compared prefix. `cache_control` markers are ignored by the check as well: your gateway can add them, move them or remove them anywhere in the request. If the gateway does break thinking, the cause is some other rewrite, such as altered message text or a changed tool definition.